**Q: I'm skeptical. If Claude missed my requirements the first time around, why would asking it to revise the same text go any better?**

The second request is a different, narrower job. In a generate-then-revise chain, the first prompt asks Claude to create the content while holding every constraint at once. The follow-up prompt hands Claude existing text along with a clear, focused improvement task, which lets it concentrate on one specific aspect at a time.

That is why an imperfect first response is acceptable. If a technical article comes back with emojis and a line identifying its author as an AI, the follow-up can direct Claude to find and remove those things and to replace cringey passages with a technical writer's wording.